**I'm staring at an empty description field for my Managed Agents custom tool. Is there a checklist of what to write?**

For a custom tool in Claude Managed Agents (beta), cover four points:

1. What the tool does.
2. When to use it, and when not to.
3. What each parameter means and how it affects the tool's behavior.
4. Any important caveats or limitations.

For a hypothetical `get_weather` tool, that could read: "Returns current weather for one city. Use it for questions about conditions right now, and don't use it for forecasts. `location` is the city name and selects which city is reported. It handles a single city per call." That lands at four sentences, within the three-to-four-sentence target; a complex tool deserves more.